`str_replace_based_edit_tool` and `text_editor_20250728` both refer to Claude's text editor tool, the Anthropic-defined tool for viewing and modifying text files, but they fill different fields of a Messages API request. The first is the value of `name`. The second is the value of `type` and identifies the version of the tool. In the Python SDK, the entry in the `tools` list looks like this:

```python
{
    "type": "text_editor_20250728",
    "name": "str_replace_based_edit_tool",
}
```